The number of thinking titles in a thinking block varies: one block may deliver several, and another may deliver none at all. These titles are the short status lines that the Claude Messages API streams in beta when a request sets `thinking.display` to `"titles"` and sends `thinking-display-titles-2026-12-01`. Since a title isn't guaranteed, the interface should run its own progress indicator from the start of the request until a title comes in.